`VIDEO_SDK_TOKEN_ENDPOINT` holds the URL that an app's clients call to fetch a short-lived Zoom Video SDK token. It is one of the required `.env` keys in the Video SDK environment variable reference of the Zoom plugin for Claude, in Anthropic's knowledge-work-plugins repository. The value comes from the developer's own backend deployment config.